Jorge trains staff at an insurance brokerage and is writing a tip sheet. When employees pick up old work in Claude Desktop on third-party (3P), some see a yellow card on their first message, some see a different question, and some see nothing.

The difference comes from where an imported session started. Claude Desktop asks for confirmation on some imported sessions the first time a message is sent:

* A session started under the app's earlier third-party configuration on the same computer either continues with no prompt or shows **Continue this conversation?**. The employee clicks **Continue** if it appears.
* Any other imported conversation or session, such as a chat brought from claude.ai, shows **Resume imported session?**. This is the yellow card, with **Go back** and **Trust and resume** buttons, and **Trust and resume** continues the session.

Replies then come from the brokerage's configured inference provider.